A big task started in the Claude desktop app continues once its window is closed, so a person can step away, follow progress, and answer Claude's questions on the web or in the mobile app. If the work involves a folder, an app, or the browser on the computer, that machine is part of the task and needs to remain powered on and awake, with the desktop app open. Idle sleep is prevented while the app is open by the Keep computer awake option in Settings, though the screen may still switch off and a shut laptop lid still causes sleep.